**What span hierarchy should I expect around a Claude call?**

*Experienced with OpenTelemetry, new to Anthropic's C# SDK. Is the API span a direct child of my span, or is there something in between?*

There is a span in between. When an Anthropic C# SDK call runs inside one of your own spans, the trace has three nested levels:

1. Your span is the outermost one.
2. The SDK span sits inside your span.
3. The Claude API span sits inside the SDK span.

This nesting is what connects Claude API spans to your own traces, so make the SDK call while your span is open. In C#, that means starting an activity from your `ActivitySource` and calling the SDK within its `using` block. Add both your source name and `com.anthropic.sdk.csharp*` to the tracer provider with `AddSource`.